Testers of a mobile banking prototype file bug reports with PNG screenshots. The developer of the triage bot wants each screenshot stored once on Claude Platform so that later requests to Claude can point to it.

The Files API does this: it stores an upload and returns an ID for Messages API requests to reference. With Anthropic's Python SDK, give `client.files.upload` a tuple of three items, which are the filename, the file opened in binary mode (`"rb"`) and the content type:

```python
import anthropic

client = anthropic.Anthropic()

image_file = client.files.upload(
    file=("photo.png", open("photo.png", "rb"), "image/png"),
)
```

The bot saves `image_file.id` with the bug report. A file can be up to 500 MB. Uploading is free, while content used in messages is billed as input tokens.

No beta header is sent, SDK 0.124.0 or later is required, and the Files API isn't on Amazon Bedrock or Google Vertex AI.